Halfway through a trial, a research nurse learns that the team has reworded the document that patients sign to agree to take part. Some patients already signed the old version, and she wants to know whether they must sign again.

The NIH/FDA clinical trial protocol template, bundled with Anthropic's clinical-trial-protocol skill in the anthropics/healthcare repository, covers this in its Statement of Compliance. Both example statements make two commitments. All changes to the consent form will be approved by the Institutional Review Board (IRB). In addition, a determination will be made on whether new consent needs to be obtained from participants who consented using a previously approved consent form.

The template therefore gives no automatic yes or no. The revised form needs IRB approval, and the question of re-consenting her earlier patients is settled by that determination, whichever of the two statements the protocol uses.